Security-related decisions are part of the stewardship of the Model Context Protocol (MCP) project, and that stewardship needs to continue through leadership changes. Clear succession procedures help keep it continuous and responsible, which supports security indirectly even though the procedures carry no direct security implications. That is the assessment made in SEP-2085, "Governance Succession and Amendment Procedures," a Final Process SEP created 2025-12-05 that defines how a Lead Maintainer's successor is appointed.